A product that lets its own end customers use Claude may want a user profile for those customers, with Messages API requests attributed to them. Claude can modify the codebase to do both. The help comes from the copy of the `claude-api` skill that ships with the latest Claude Code version, through its user profile setup subcommand:

```text
/claude-api user-profiles
```